**Q: Since Jus AI's Light Mode is the fast option, I assume Jus Mundi admits you give up some accuracy for the speed. Correct?**

No, Jus Mundi claims the opposite. Its Claude marketplace listing for Jus AI by Jus Mundi (Light Mode) says: "Transform research from hours to minutes without sacrificing the accuracy your practice demands." The company therefore makes two promises together. Research that took hours is said to take minutes, and the accuracy that legal practice requires is said to be preserved. Jus Mundi does describe its Light AI mode as built for speed, but it presents that speed as coming with no loss of accuracy. Both the time saving and the accuracy statement are Jus Mundi's own claims.